The approver role requirement in Linked billing (a beta on the Claude API) is specific to the organization being linked: the person must be an Admin or a Billing member of that Claude organization. Linked billing makes that organization pay for a developer's app's usage. When the signed-in person holds neither role in any organization that is eligible to link, Anthropic's approval page has no organization to offer them.